**Q: I've run the CA script for the Agent Proxy. How do I get its output into the cluster, and what do I clean up?**

First confirm that the cluster meets both pod conditions for Claude Code's self-hosted Agent Proxy (public beta): apart from the cluster's own controllers and administrators, nothing else reads the proxy's secrets and nothing else changes it.

Then, in the folder you set as the script's `DEST`, create one Secret for the interception CA (certificate authority) and one for the TLS files. Replace `<context>` with the cluster's context:

```bash
kubectl --context '<context>' -n agent-proxy create secret generic agent-proxy-ca --from-file=interception-ca.pem
kubectl --context '<context>' -n agent-proxy create secret generic agent-proxy-tls --from-file=tls.crt --from-file=tls.key
```

Once both Secrets exist, delete `interception-ca.pem` and `tls.key` from the folder, and keep the `.crt` files.